An online course site opens its chat widget with a fixed greeting that appears before Claude is ever called. The developer wonders whether he must make a throwaway request just to get a "real" greeting into the history.

No extra call is needed. In a Messages API request, earlier `assistant` messages don't have to come from Claude, and the developer can write them himself. This Anthropic Python SDK example includes a hand-written "Hello!":

```python
import anthropic

message = anthropic.Anthropic().messages.create(
    model="claude-opus-5-6",
    max_tokens=1024,
    messages=[
        {"role": "user", "content": "Hello, Claude"},
        {"role": "assistant", "content": "Hello!"},
        {"role": "user", "content": "Can you describe LLMs to me?"},
    ],
)
print(message)
```

The last message in `messages` is a special case. A developer-written `assistant` message in last position is a prefill, text that Claude continues, and only Claude 4.5 and earlier models that aren't retired accept one. This request to `claude-opus-5-6` ends with a `user` message.